**Beta headers in practice: one value, two places to send it**

Some Claude Platform capabilities reach developers before they become part of the standard API. A beta header is the means of access to these experimental features and new model capabilities.

Per-message effort illustrates the mechanism. The feature lets a `system` message inside `messages` change the effort level partway through a conversation. It belongs to the Messages API, it is in beta, and its beta value is `mid-conversation-output-config-2026-07-01`.

That value is normally sent as a header. In the Python SDK, it is passed to `client.beta.messages.create` like this:

```python
betas=["mid-conversation-output-config-2026-07-01"]
```

Amazon Bedrock (`bedrock-runtime`), which covers the InvokeModel API, is the exception. The same string goes in the `anthropic_beta` array of the request body in place of the header. This fragment shows only that field:

```json
{
  "anthropic_beta": ["mid-conversation-output-config-2026-07-01"]
}
```

Sending the value is necessary but not sufficient. Per-message effort exists only on select models, and the set changes from one platform to another, so the model must also be supported where the request runs. On `bedrock-runtime` six models qualify: Claude Fable 5.2, Claude Fable 5.1, Claude Mythos 5.2, Claude Opus 5.6, Claude Opus 5.5 and Claude Sonnet 5.6.

A request for Claude Opus 5 shows the limit. That model supports per-message effort on the Claude API, yet it is absent from the `bedrock-runtime` list. On Amazon Bedrock, Claude Opus 5 answers a per-message effort change with the 400 error `Extra inputs are not permitted`.